Marta runs a small furniture shop and spends Friday afternoons copying product details from other retailers' websites into a spreadsheet by hand. She already uses Claude and wonders whether there is a ready-made way to pull data from websites through it.

The Claude marketplace has a connector for this, Apify, listed at claude.com/marketplace/plugins/apify-connector. Its listing says it can extract data from any website with the thousands of scrapers, crawlers and automations on Apify Store, which is Apify's marketplace of such tools. E-commerce sites like the ones Marta copies from are among the sources that the listing names.

To get started, she goes to the Apify page in the Claude marketplace and selects "Add to Claude", a link that opens in a new tab.